**Q: We blocked all desktop extensions during a trial and now want them back. How do I reverse it?**

Open **Organization settings > Connectors** and choose how far to reopen access. To bring back just your approved extensions, select **Allow only the extensions on the list**, which leaves the allowlist in force. To let members use any extension, turn off the **Limit the desktop extensions that your team can install on their desktop.** toggle, then select **Allow any extension** in the **Allow any desktop extension?** dialog. These steps undo **Block all desktop extensions**, the beta control on Enterprise plans for Claude Desktop 4.29.0 or later. A device key that turns off extensions or the directory on a computer still takes priority there.